**When a rep looks up an account in Tome's sales assistant, what does Claude actually generate?**

Anthropic's case study on Tome lists four outputs. The first is a concise summary of the target account. The second is an identification of that account's key strategic initiatives. Third come recommendations for positioning the product based on those initiatives, and fourth are suggestions of key decision makers to contact. Claude produces them by analyzing data that Tome pulls from the company's sales and marketing stack, together with external sources such as financial filings, websites and news.